To tell audio from chat or a transcript from a screen share, a Zoom RTMS client reads the `msg_type` number on each incoming media message. Five kinds of media are defined in the RTMS connection reference of the Zoom Plugin, part of Anthropic's knowledge-work-plugins repository. Chat arrives as 18, transcript as 17, screen share as 16, video as 15 and audio as 14, which together make up the media message types.